A medical coding specialist has seen referrals collapse because nobody could reproduce the figure or name the rule behind it. Before trusting a new screening tool, he asks what happens to a finding whose number doesn't check out.

In the fraud-detection skill of Anthropic's anthropics/healthcare repository, such a finding is removed. The citation gate, `scripts/gate.js`, independently recomputes every cited number. Findings that are uncited, or whose numbers do not reproduce, are dropped. The skill names this rule "citation-or-zero" and states it in one sentence: "Every allegation cites a public rule with a value the gate independently recomputes, or it is dropped."

The gate sits early in `scripts/pipeline.js`, which follows the sequence run → gate → roll up → rank. A dropped finding is therefore gone before findings are rolled up and ranked into `referrals.json`.